A lawyer at an equipment leasing company is preparing a letter to a lessee in default. One version simply states what is owed. Another floats accepting less to end the matter. She is unsure whether the two should be treated the same way, and the dispute could land in federal or state court.

Question 12 of the `/demand-intake` skill, in Anthropic's claude-for-legal litigation-legal plugin, takes this up for material demands or with `--full`. Claude is told to research the settlement-communication protections applicable in the forum: FRE 408 in federal court, and the state equivalent otherwise. The point is to determine whether the letter is a settlement communication that should be protected or an assertion of rights that shouldn't be.

The intake file records whether the letter is protected in the forum, with reasoning and a primary-source citation for the applicable rule. Like every output of the plugin, it is a draft for her review.